Infrastructure engineer Mei-Ling is turning her team's setup checklist into Python. One checklist step registers an outside key entry with the organization, and later steps look that entry up, amend it and compare it with the others on record. So far these are four separate curl commands in a wiki.

All four map onto external keys in the Anthropic Python SDK, a beta resource at `client.beta.organization.external_keys`:

```python
external_keys = client.beta.organization.external_keys
created = external_keys.create(**params)
fetched = external_keys.retrieve(external_key_id)
changed = external_keys.update(external_key_id, **params)
page = external_keys.list(**params)
```

`create` is POST /v1/organizations/external_keys. `retrieve` is GET /v1/organizations/external_keys/{external_key_id}, and `update` is a POST to that per-key path. Each of those three returns a `BetaExternalKey`. The fourth, `list`, is GET /v1/organizations/external_keys and gives Mei-Ling a `SyncPageCursor[BetaExternalKey]`. In her code, `client` is the SDK client and `params` holds each request's keyword arguments.